A C# codebase that calls Claude on both Amazon Bedrock (`bedrock-runtime`) and Microsoft Foundry faces the same credential choice twice: pass explicit credentials, or use the platform's helper method. The helper classes in the Anthropic C# SDK have different names. On the Foundry side, `AnthropicFoundryClient` from the `Anthropic.Foundry` package is used with `DefaultAnthropicFoundryCredentials.FromEnv()`. On the Bedrock side, `AnthropicBedrockClient` from the `Anthropic.Bedrock` package accepts `AnthropicBedrockCredentialsHelper.FromEnv()`.